**What has to exist before I open a session?**

*Beginner here. Can I start a Claude Managed Agents session first and decide on the agent and sandbox afterwards?*

The order runs the other way. A session is a running instance of an agent inside an environment, and the call that creates it points at both by ID, so make them first with `client.beta.agents.create` and `client.beta.environments.create`. With those results stored as `agent` and `environment`, the Python SDK call for this beta feature is:

```python
session = client.beta.sessions.create(
    agent=agent.id,
    environment_id=environment.id,
    title="Quickstart session",
)

print(f"Session ID: {session.id}")
```

The agent's ID goes in `agent` and the environment's ID in `environment_id`. This example supplies a `title` too. Hold on to `session.id`, since sending and streaming events both take it.